Three topics make up the Claude Platform page titled "Model IDs and versioning": model IDs, aliases, and pinned snapshots, with an explanation of how they work. Its address is https://platform.claude.com/docs/en/about-claude/models/model-ids-and-versions. A model's overview lists the ID strings themselves, for example `claude-mythos-5` on the Claude API and `anthropic.claude-mythos-5` on Amazon Bedrock for Claude Mythos 5, while "Model IDs and versioning" describes the workings of such identifiers.